# A Session with the Code Modernization Pane, in Order

This illustrative sequence follows a user of the Code Modernization plugin for Claude Code who has enabled its early-access live progress pane.

**1. Choosing the system.** The workspace holds two systems, so the **system 1/2** button is shown. Pressing it makes the pane follow the next one.

**2. Reviewing rules.** The user presses **review rules** to open the deck of business-rule cards. Typing `/modernize-review-pane` opens it too; its default selection, `flagged`, covers P0 rules with a defect, an SME (subject-matter expert) note or less than High confidence, while `p0` and `all` are the alternatives. A filter can match an id, a domain, a title or a cited file. The separate plugin command `/code-modernization:modernize-review` asks in pop-ups and works without the pane.

**3. Signing.** The brief is unsigned, so **sign the brief** is visible and opens the sign-off dialog. The pane learns the brief's phases and approval by reading the file by pattern, with no model call.

**4. Starting the next step.** **put in prompt** places the command under **Next** in the prompt box. Nothing runs until the user presses Enter.

**5. Agents at work.** While they work, **stop the run** is shown and can interrupt the turn.

**6. Verdicts.** The pane shows them as the script wrote them in `VERIFICATION.json`. Anything it cannot read that way is marked unknown and not guessed.

**7. Clearing the screen.** **hide** closes the pane, and **show pane** brings it back.